**Self-test: Claude Message Batches in the Anthropic Python SDK**

A Message Batch is a set of Messages API requests processed asynchronously. In these exercises, `client` is `anthropic.Anthropic()`.

**1. Forty questions concern the same novel. How do the batch requests share it through prompt caching?**
Build one `system` list. Its text block containing the novel carries `"cache_control": {"type": "ephemeral"}`. Every request passes that list as `system=shared_system` in `MessageCreateParamsNonStreaming`, and only the user question in `messages` differs.

**2. How are many inputs turned into requests without repeating code?**
Write a list comprehension over `enumerate(items)`. Each pass creates a `Request` with an ID such as `custom_id=f"classify-{i}"` and `params=MessageCreateParamsNonStreaming(...)` holding `model`, `max_tokens` and `messages`. The finished list goes to `client.messages.batches.create(requests=requests)`.

**3. After the batch ends, how is each answer matched to its input?**
Use the `custom_id` as a dictionary key:

```python
answers = {}
for result in client.messages.batches.results(batch.id):
    if result.result.type == "succeeded":
        msg = result.result.message
        answers[result.custom_id] = next((b.text for b in msg.content if b.type == "text"), "")
```

The message is read only after the type is confirmed as `"succeeded"`.

**4. Does this loop stop after one page?**

```python
for batch in client.messages.batches.list(limit=20):
    print(batch.id, batch.processing_status)
```

It does not. The iteration auto-paginates and prints the ID and status of all batches.

**5. Which methods give manual control over paging instead?**
If `first_page` holds the return value of `list()`, they are `first_page.has_next_page()`, `first_page.get_next_page()` and `first_page.next_page_info()`.